**`kubectl apply` as the install method: what a domain or ID fix involves**

`kubectl apply` settles which correction path a Claude Enterprise MCP tunnel takes, since an install made this way always uses your own server certificate. Setup doesn't run with that option. To deploy a corrected domain or ID, check the certificate against the correct domain, renew it for that domain if a check fails, and apply the change in the cluster. Test the tunnel with a tool call afterward. A research preview tunnel must be on release 3.0.0 or later for these steps to apply.